`SDK_UT_WITHOUT_LOGIN` is the `JoinParam.userType` value that lets a bot join a meeting through the Zoom Meeting SDK for Linux without logging in. The details go in a `JoinParam4WithoutLogin` struct at `joinParam.param.withoutloginuserJoin`. The example in the Zoom plugin for Claude fills five fields, converting the meeting number from a string with `std::stoull` and storing the password in `psw`.

```cpp
JoinParam joinParam;
joinParam.userType = SDK_UT_WITHOUT_LOGIN;

JoinParam4WithoutLogin& params = joinParam.param.withoutloginuserJoin;
params.meetingNumber = std::stoull(meeting_number);
params.userName = "BotUser";
params.psw = meeting_password.c_str();
params.isVideoOff = false;
params.isAudioOff = false;
```